One contractor is porting a gym's workout-plan generator into four codebases: Python, TypeScript, C# and Ruby. Each calls Claude Platform on AWS, Anthropic's service reached through AWS infrastructure. He copies the client name from one language to the next, adjusting only the syntax, and the Ruby version stops with a `NameError`.

The name is capitalized differently per SDK, so it can't be copied across:

| Language | Client name | Construction |
|---|---|---|
| Python | `AnthropicAWS` | `AnthropicAWS()` |
| TypeScript | `AnthropicAws` | `new AnthropicAws()` |
| C# | `AnthropicAwsClient` | `new AnthropicAwsClient()` |
| Ruby | `Anthropic::AWSClient` | `Anthropic::AWSClient.new` |

Python and Ruby write `AWS` in capitals, while TypeScript and C# write `Aws`. The contractor had carried the C# style into Ruby as `AwsClient`, and that spelling causes the `NameError`; `AWSClient` fixes it. The no-argument forms above need `AWS_REGION` and `ANTHROPIC_AWS_WORKSPACE_ID` set in the environment.